Every Claude Code session in a migration needs to read the same operating manual, and in the Claude Code Migration Kit that manual is the kit's `CLAUDE.md`. It has to be copied or `@`-imported into the `CLAUDE.md` of the repo being migrated ahead of the six steps. The kit itself arrives by a clone placed in or next to that repo, and a skill can optionally be added:

```
git clone <kit> ./migration-kit
cp -r migration-kit/skill ~/.claude/skills/code-migration
```

Whoever installs the skill must then edit the installed SKILL.md to replace `[kit path]`.